**Q: I expected to get my in-process MCP server object back from `get_mcp_status()` through `config["instance"]`, but the key isn't there. Bug?**

That's the intended shape. In the Claude Agent SDK for Python, `get_mcp_status()` reports an in-process SDK server's config as `McpSdkServerConfigStatus`, the serializable form of `McpSdkServerConfig`. It has only two fields, `type` (`"sdk"`) and `name` (`str`). The in-process `instance`, which holds the MCP Server object in the config you supplied, is omitted.

```python
# What you configure (McpSdkServerConfig); my_server is your MCP Server instance
{"type": "sdk", "name": "tools", "instance": my_server}

# What status reports (McpSdkServerConfigStatus)
{"type": "sdk", "name": "tools"}
```

If later code needs the server object, keep your own reference to it.